Tone, response length and formatting preferences can be set for a single Claude Code invocation through a CLI flag passed when the session starts. Compaction never removes these instructions, and caching after the session's first request keeps their context cost moderate, according to Anthropic. The method is known as appending the system prompt.